**How can I tell whether an old month's project rows changed because spend was revised or because it was reassigned?**

Look at your organization's total for that month. In Usage and Cost Analytics API reports by project and project tag (beta, header `analytics-usage-cost-2026-08-24`), a changed total means that usage and cost themselves changed later, which the API's data freshness rules allow.

Reassignment behaves differently. Some usage from before December 15, 2026 (UTC) can move from one project to another, and a move leaves the organization's total unchanged. If one project's row shrank, another's grew, and the total held steady, a move between projects is the cause to check. Either kind of change is expected, since no fixed date makes a month final.